David-Alexandre Jost wrote the Epilepsy Foundation's AWS Imagine grant submission in a single day with Claude, which by then had the context of how he works around Sage, the Foundation's AI epilepsy assistant. In a Q&A with Anthropic, the Chief Technology and Innovations Officer said that this same context can help across the organization. He attached a condition: the wider benefit comes once people know how to use it.